Beyond its match conditions, a Workload Identity Federation rule for GitHub Actions access to the Claude API records an issuer, a target, a workspace, a scope and a token lifetime. In JSON, one example fills them in as follows:

```json
"issuer_id": "fdis_...",
"target": {
  "type": "service_account",
  "service_account_id": "svac_..."
},
"workspace_id": "wrkspc_...",
"oauth_scope": "workspace:developer",
"token_lifetime_seconds": 600
```

The target is a service account, the lifetime is 600 seconds, and the scope is `workspace:developer`. This excerpt comes from the example Anthropic federation rule called `gha-main`, which also has a `name` and a `match` object.